Returning without an exception is not enough for a review to count as finished in the Claude Cookbook's scheduled repository reviewer. This Python Claude Agent SDK notebook demands three more things from each run: a result subtype of "success", a `session_id` that is not None, and a non-empty structured payload. The test for run 1 reads:

```python
if first.subtype != "success" or first.session_id is None or not first.payload:
```

Missing any one of them stops the cycle with a `RuntimeError`. Just before raising, the code prints the marker it also uses for a caught `ResultError`, which is `REVIEW-CYCLE-INCOMPLETE`.